**Include organizations** is part of the narrower of two **Scope** choices for the Claude Console app of Claude Models on Google Cloud (Anthropic managed) in the Google Admin console. To cover the people who hold `roles/claude.admin`, click **Select org units**, then **Include organizations**, tick the checkbox of every organizational unit those people belong to, and click **Select**. The wider choice needs no change: with the top organizational unit left selected, the approval covers everyone. Click **Continue** after either.